MCP tunnels in Claude Enterprise guard the traffic that moves between Anthropic and the tunnel stack running in a customer's network. A member's call to an MCP server travels in three hops. First, tool arguments and results move between the member's app and Anthropic through Anthropic's content delivery network (CDN), just as any other Claude request or response does. Second, the request crosses the CDN and reaches the organization's proxy over the tunnel client's connection. Third, the proxy decrypts the request and forwards it along a route to the MCP server.